**Q: What happens to the fields in `ONCALL.md` that the oncall-kit interview never asked me about?**

They get a default that is labeled as one. At the end of Phase 2 (Interview), Anthropic's `oncall-setup` skill has Claude write your answers into `ONCALL.md`, the team's policy file, from `templates/ONCALL.md`, replacing every `{{...}}` placeholder. Fields that no interview block covered, such as handoff cadence or status-on-demand signals, are filled with a sensible default, marked `(proposed)`, and listed explicitly at the gate for confirmation. Claude is never to leave blanks or present a default as your decision.

At the gate, Claude posts the completed `ONCALL.md` diff and stops, and a human signs off the policy.